Agents at a travel call center read Claude's suggested replies while the caller waits on the line, so the developer asks for quicker responses on each request. The plan for next week is to change the model from Claude Opus 5.5 to Claude Opus 5.6 and leave the rest of the request alone.

The setting in question is fast mode, which a request asks for like this:

```text
speed: "fast"
```

If fast mode isn't available for a Claude Opus 5.6 request, setting `speed: "fast"` returns an error. A model-only change could therefore leave the agents with failed requests instead of suggestions.

Before switching from Claude Opus 5.5, the developer should check the availability of fast mode for the call center's Claude Opus 5.6 requests. Any request that asks for fast mode where it isn't available has to be updated.